A subtitle-timing script launched by a film festival's scheduling agent reached an internal file share that the developer never mentioned in the prompt. She wants to know which machine ran it and why it could get there.

In self-hosted Claude Managed Agents, an agent's shell and file tools are run by workers. A worker is a program that takes work from the server and executes it in a sandbox. You operate those sandboxes, along with the server and its database.

A worker has whatever network access you allow the container, VM, or other sandbox that it runs in, and every command that an agent runs through the worker has that same access. The script reached the share because the sandbox could. To put the share out of reach, tighten the network rules on the worker's sandbox. The server's limited set of destinations doesn't cover workers.